Thinking blocks produced by Claude Sonnet 5.5 and Claude Haiku 5.5 fall under the prefix check on Claude Sonnet 5.6, which requires everything before a returned block to be unchanged. For Messages API migrations from those two models, system prompt or tool changes belong in new conversations. A running conversation that needs an edit, or already contains one, has two paths: finish it on the current model, or drop the failing blocks. Dropping uses the `thinking-binding-controls-2026-08-01` beta header with `prefix_mismatch_behavior` set to `"drop_block"`, a stopgap that can raise output tokens.